# A bridge coach that loses everything except the recommended bid

A card-club member wrote a Rust bidding coach that calls Claude with thinking turned on. It prints `message.text()`, and players see the recommended bid. They would also like any thinking that came back with the reply labelled separately.

In the Anthropic Rust SDK, which is in beta, `text()` returns only a reply's text. The reply itself is a list of content blocks, typed pieces held in `message.content`. Other content is read by looping over the blocks and matching on their kind:

```rust
let message = client.messages().create(params).await?;
for block in &message.content {
    match block {
        ContentBlock::Thinking(block) => println!("Thinking: {}", block.thinking),
        ContentBlock::Text(block) => println!("{}", block.text),
        _ => {}
    }
}
```

A thinking block keeps its content in the `thinking` field, and a text block keeps it in `text`. The final `_ => {}` arm skips every other kind of block.